**Decision guide: should your Claude chat interface on Amazon Bedrock stream?**

**The question.** A chat application that calls Claude through Amazon Bedrock can either wait for the entire response and show it at once, or stream it, which means showing text piece by piece while it is generated. Streaming is done with the `converse_stream` function.

**What waiting costs.** People using a chat interface expect a reply to start appearing immediately. A complete response can mean a wait of 10-30 seconds, and during that time a non-streaming interface has none of the reply to show.

**The recommendation.** For a chat interface, choose `converse_stream`. The interaction changes from "submit and wait" to "submit and watch the response appear," and the application feels much more responsive and engaging.

**What streaming asks of you.** Printing chunks to a console is enough for an experiment, but a real application typically takes on four jobs:

- *Delivery.* The server sends each text chunk to the frontend, using either WebSockets or Server-Sent Events.
- *Display.* The UI updates in real time so that the user sees the response grow.
- *Storage.* Once streaming finishes, the application saves the complete message. Because the text arrives in pieces, the server has to assemble it along the way.
- *Error handling.* The application deals with any errors that might occur while the stream is running.

**An example.** A team builds an assistant that answers database hosting questions. With `converse_stream`, the user sees "You can" appear, then "host a", then "Postgres", as the server relays each piece. After the last piece, the server stores the full answer.